`iat` and `exp` are fields in a Zoom Meeting SDK signature payload, and the Meeting SDK Signature Playbook in the partner-built Zoom plugin for Claude gives them a rule of their own. It advises keeping both values reasonable and accounting for clock skew, meaning a server clock that is off from the correct time. The reason the playbook gives is that server time matters.